`serverCertSecret: tunnel-tls` connects the proxy of a Claude Enterprise MCP tunnel to a certificate that you issued under "Your own server certificate". Create and check the certificates before you deploy, and go on only if the server certificate check passes. Then replace the `certificates` block in `values.yaml`:

```yaml
certificates:
  serverCertSecret: tunnel-tls
```

Create the Secret from the directory that holds the certificate and its key:

```bash
kubectl -n mcp-tunnel create secret generic tunnel-tls \
  --from-file=tls.crt --from-file=tls.key
```